**Was the call attempted or never sent?**

A brewery's developer sees silence in the access log of the server that vets prompts to Claude. She wants to know whether to debug the network or recheck the address she typed.

**Recent errors** on the Inference hooks settings page (claude.ai, Claude Enterprise only) separates the two cases. `DlpWebhookBlockedError` means no request went out, because the endpoint URL isn't an `https://` URL on port 443 or can't be parsed. Correct the URL. `DlpWebhookTransportError` means the connection to the AI security server failed or dropped before a complete answer arrived. Possible causes include a hostname that didn't resolve, a refused or reset connection, and a failed TLS handshake. A network problem on Anthropic's side can show up this way too.

Both carry the `webhook_error` category. Neither counts toward the circuit breaker, the safeguard that stops enforcement after sustained server failures.